**Daytona for a web-browsing Claude agent: right pick? I thought all the partner drivers did both browser and desktop.**

They don't all do both. The beta toolsets in Anthropic's Python and TypeScript SDKs come in two kinds: the browser toolset, through which Claude navigates and reads webpages, and the computer toolset, through which Claude gets desktop screenshots and uses the mouse and keyboard. Partner coverage splits this way:

- **Browser Use:** browser toolset
- **Browserbase:** browser toolset, through its Stagehand driver
- **Daytona:** computer toolset
- **E2B:** both toolsets

Daytona's driver is for the computer toolset. If you want the browser toolset, choose among Browser Use, Browserbase, and E2B. Of the four, E2B is the one that publishes drivers for both kinds.